The `gateway` path is one option in the Claude Office add-in's direct cloud setup, run through Anthropic's `claude-for-msft-365-install` plugin. On this path the add-in sends requests to the organization's own LLM gateway, which forwards them to whatever sits behind it. No provisioning is needed. The manifest carries the key `gateway_url`, and it also carries `gateway_api_format` when the gateway does not use `/v1/messages`.

```
gateway_url
gateway_api_format   (only if not /v1/messages)
```